Claude's large context window, meaning the amount of text the model can take in at once, was crucial to Dolly's choice of Claude, according to Dolly CTO Owen Morgan. He said it lets Dolly include full essays, curriculum standards and historical student performance in a single prompt without losing focus on the grading task. Dolly is an education company serving UK teachers, and Anthropic's case study on it does not name the Claude model version involved.